Listing agents, fetching one agent, creating a session, sending a message, interrupting, reading a session, listing its events and archiving it are each available as an MCP tool that wraps the matching Claude Managed Agents endpoint directly. The tool names are `list_agents`, `get_agent`, `create_session`, `send_message`, `interrupt`, `get_session`, `list_events` and `archive_session`. These eight straight 1:1 wrappers make up all but one of the nine tools in the TypeScript MCP server quickstart, found at `managed-agents/mcp-server-typescript` in Anthropic's claude-quickstarts repository.